**Q: What's the cert renewal one-liner for a Claude Enterprise MCP tunnel on Docker Compose, and who should run it after `data/` comes back from a backup?**

From the deployment directory:

```bash
docker compose run --rm -T setup renew-cert --output=dir:/data --renew-before=720h
```

A restored server certificate can be expired, but renewal isn't the answer for every host. Take the first case that matches:

- **You use your own server certificate:** copy the current one in, using the copy command from the certificate setup steps. This takes priority on any host.
- **The host is an added host:** copy the certificate from the first host.
- **The host is the first host:** run the renewal command above.

Once the certificate is updated, create both containers again to finish the restore.